An upload to the Plugins API for Claude Enterprise can return an error even though its files are already saved. This happens when storage succeeds but members cannot yet be given access to the skills in the plugin. The HTTP status in that situation is `503`. A client recognizes the case by reading `error.details.error_code` in the response body, where the value is `registration_pending`.